**Worked Example: Load Order with Two Claude Code Mods**

A mod is a TypeScript function that hooks into an event emitted by Claude Code, such as a tool call, a permission request, or the drawing of part of the screen. It can run before the event, after it, or instead of it, or it can wrap the event with code on both sides.

**Setup.** An admin on a Team plan wants two mods modeled on Anthropic's examples for teams. Mod A is an audit logger that records every call every other mod makes. Mod B is a production safeguard that requires confirmation before any command touches production config. Suppose both hook the same tool-call event.

**Which loads first?** Mods on the same event run in load order, and Anthropic's audit example depends on the logging mod loading first. Mod A therefore goes ahead of Mod B.

**What each sees.** Mod A sees the event first, and Mod B sees it next. Being first to load, Mod A sees the result last. The same rule allows mods from different authors to be stacked.

**The catch.** On Team and Enterprise plans, and on any machine with managed settings, first place normally belongs to the built-in `sec-default` ("security default") mod. It keeps user-installed mods from risky actions such as overriding permission deny rules. The admin is allowed to load Mod A first instead, but keeping those restrictions requires adding `sec-default` to the list.

**Possible additions.** Further mods could block, rewrite, or retry tool calls, approve or deny permission requests, rewrite prompts before they reach the model, or redact secrets from tool output before Claude reads it. Anthropic's remaining team example is a pane beside the conversation showing CI/CD pipeline status as builds pass or fail.